Two editors at a publishing house believe their Claude panes in Word look slightly different. Their support lead wants to know whether Anthropic learns which version of a feature each person was shown.

It does. Claude for M365 asks `claude.ai` which features to show through feature-flag requests, and it then reports the feature variants it showed. In every deployment, including third-party platform deployments on Vertex AI, Bedrock, Azure, or a gateway, the add-in sends a usage event for each variant it showed. Usage events go to Anthropic's server at `pivot.claude.ai`, which forwards them to Anthropic's event logging service.

If the editors sign in with Claude accounts, a second report exists as well: the add-in also sends each variant it showed directly to Anthropic, with the organization ID.